`type: "agent_with_overrides"` is the value passed inside `agent` when creating a Claude Managed Agents session that should differ from its agent's configuration. Added on June 30, 2026, it let the session replace the model, system prompt, tools, MCP servers or skills.

```json
"type": "agent_with_overrides"
```

The replacement held for that single session only, and the agent itself was unchanged.